**Replacing, removing or turning off a key or bucket with the data controls API**

The data controls API (beta) lets a platform replace, remove or turn off the key or bucket set on an end customer's user profile for Enterprise Frontier Safeguards (EFS) on Claude Models on Google Cloud (Google managed). None of these actions frees the resource for immediate shutdown. Its holder must keep it working in Google Cloud afterward, because Anthropic still needs it for the data already stored.